**Q: Where is the auto memory location that the Agent SDK's `claude_code` preset puts in the system prompt? Is it the same for my whole team?**

By default it is not the same. In the Claude Agent SDK, the location defaults to an absolute path under `~/.claude/projects/`, and it is named for the path of the repository on disk. A teammate with another user account, another machine, or simply another checkout of the same repository therefore gets a different value. Since the `claude_code` preset (the Claude Code CLI's system prompt) embeds this location ahead of any `append` text, those sessions end up with different system prompts and by default can't share a prompt cache entry.